**`user.interrupt` is not a resume signal**

`user.interrupt` sent to a Claude Managed Agents (beta) session with all threads paused at the budget cap is accepted, yet it doesn't continue the session. It stops no thread, since each is already paused, and it never appears in the event list. It can still have an effect when the session has open workflow runs: the interrupt can pause them. Runs paused this way do not resume when the budget is later changed or removed.